# Comparing interfaces: where the static/dynamic prompt boundary can be set

A custom system prompt can be divided into a static part, which stays cached, and a per-request part. The way to mark the division depends on how you run Claude.

## Claude Code CLI

With `--system-prompt` or `--system-prompt-file`, the prompt is a single string, so the boundary is a line of text inside it. That line must contain only the marker:

```text
You triage support tickets. Label each one by severity.
__SYSTEM_PROMPT_DYNAMIC_BOUNDARY__
Customer plan: Enterprise.
```

Claude Code v2.1.275 or later splits at the first such line, produces two blocks, and removes the line.

## TypeScript Agent SDK

Here `systemPrompt` accepts an array of strings, and the exported `SYSTEM_PROMPT_DYNAMIC_BOUNDARY` constant sits between the static and per-request elements:

```typescript
systemPrompt: [instructions, SYSTEM_PROMPT_DYNAMIC_BOUNDARY, ticketContext]
```

In this line, `instructions` is the fixed text and `ticketContext` is the text that varies. Prefer this form in the SDK, because the array carries the boundary with no marker line in the prompt text. A repeated marker is resolved in favor of the first: it makes the split and the rest are removed. An array with no marker collapses into one block, just as a plain string would.

## Python Agent SDK

The array form isn't available for `system_prompt`.

## Minimum version on other platforms

Outside the Claude API and Claude Platform on AWS, such as on Amazon Bedrock or an LLM gateway, splitting requires Claude Code v2.1.334 or later. So does running with pre-release capabilities off, for example with `CLAUDE_CODE_DISABLE_EXPERIMENTAL_BETAS=1`. The TypeScript SDK bundles v2.1.334 or later from v0.3.334.